# How to sign in from the terminal before calling Claude in Amazon Bedrock

These steps use the AWS CLI and IAM Identity Center, AWS's sign-in service. Collect four items from your AWS admin first: the AWS account, the role name, the start URL where you sign in, and the AWS Region hosting IAM Identity Center.

**1. Create a profile.** A profile is a named group of sign-in settings that the CLI saves.

```bash
aws configure sso
```

| Prompt | Answer |
|---|---|
| Session name | any short name, such as `my-sso` |
| Start URL | the URL from your admin |
| IAM Identity Center Region | the Region from your admin |
| Registration scopes | `sso:account:access` |

A browser opens for sign-in; if it doesn't, follow the instructions the command prints. Choose the account and role your admin named, then answer the last three prompts with `us-east-1` for the profile's Region, `json` for the output format and `default` for the profile name. The name `default` lets the next commands run unchanged, since the CLI uses that profile whenever a command names none.

**2. Sign in.**

```bash
aws sso login
```

Once you finish in the browser, the terminal prints a line beginning "Successfully logged into Start URL". The CLI now holds short-lived credentials. Repeat this command whenever they expire.

**3. Confirm who you are.**

```bash
aws sts get-caller-identity
```

`Account` should be your AWS account ID. `Arn`, AWS's full name for the signed-in role, should contain the role name you picked. Claude usage is charged to the AWS bill, so this check matters. If either value is wrong, run `aws configure sso` again and select the correct account and role.